# Decision guide: work span or request span?

Two OpenTelemetry spans on the client side of the Claude API answer different questions. `anthropic.environment.work` covers one work item in a self-hosted sandbox. `anthropic.<resources>.<method>` covers one request from an Anthropic SDK method that has no dedicated span definition, such as `anthropic.files.upload` or `anthropic.models.list`.

| | `anthropic.environment.work` | `anthropic.<resources>.<method>` |
| --- | --- | --- |
| Emitted by | The CLI (`ant`) and the SDK in Python, TypeScript, and Go | The SDK |
| Kind | `INTERNAL` | `CLIENT` |
| Parent | The span current when the environment worker or the work poller gets the work item | The span current when the application calls the method |
| With no current span | No parent | No parent |

**Choose the work span** to follow what happened to a claimed work item. The environment worker and the work poller are the SDK helpers that claim these items. If you run `ant beta:worker poll`, search among root spans, because that command's work span is a root span.

**Choose the request span** to inspect a single SDK call. Don't look for detail beneath it, since this span has no children.

**Narrow by object** when the question is about an agent or about memory. SDK request spans have these string attributes:

- `gen_ai.agent.id`, the agent ID, on the agent methods
- `gen_ai.memory.store.id`, the memory store ID, on the memory store methods
- `gen_ai.memory.record.id`, the memory ID, on the memory methods

A filter on span kind separates the two quickly: `CLIENT` keeps the request spans and drops the work spans.